**Worked example: an old scvi-tools install that cannot find `setup_anndata`**

Suppose a researcher runs a script written for the current scvi-tools API and finds that `setup_anndata` is missing. The scvi-tools environment setup reference in Anthropic's bio-research plugin (repository anthropics/knowledge-work-plugins) lists this as a known compatibility issue. It affects scvi-tools releases earlier than 1.0, and the stated solution is to upgrade to 1.0 or newer. In the deprecated 0.x API the call was `scvi.data.setup_anndata(adata, ...)`, while in 1.x it belongs to the model class, as `scvi.model.SCVI.setup_anndata(adata, ...)`.

The researcher has two upgrade commands to choose from. Running `pip install --upgrade scvi-tools` fetches the latest scvi-tools. Running `pip install --upgrade scvi-tools scanpy anndata torch` also upgrades scanpy, anndata and torch, which is the form the reference labels "Upgrade all dependencies".

After upgrading, the researcher runs the reference's quick test, which exercises the very method that was missing:

```python
import scvi
import scanpy as sc

adata = scvi.data.heart_cell_atlas_subsampled()
print(f"Loaded test data: {adata.shape}")

scvi.model.SCVI.setup_anndata(adata, layer="counts", batch_key="cell_source")
model = scvi.model.SCVI(adata, n_latent=10)
print("Model created successfully")

model.train(max_epochs=1)
print("Training works!")
```

The sample dataset comes from `scvi.data.heart_cell_atlas_subsampled()`, and the printed `adata.shape` shows that it arrived. Next, the 1.x setup call registers the `counts` layer with `cell_source` as the batch key, and the scVI model is built with `n_latent=10`. Training is limited to one epoch by `max_epochs=1`, because the run is meant as a quick check that training works.